**A truncated summary and a clean error log**

A travel-planning chatbot on Claude Opus 5.6 turns on compaction (in beta), which summarizes the conversation once it reaches a token threshold. Users report that the bot lost itinerary details, yet no errors were logged. The developer had raised `max_tokens` on only some requests.

Where the larger limit belongs depends on how compaction is triggered. With a token threshold, it goes on every request that turns compaction on. A lower value can leave the summary cut off or absent, and no error is raised. With on-demand compaction, it goes on the request asking for the summary, and the application should handle a missing summary.

For Claude Opus 5.6, that limit is at least 16,000, or at least 64,000 with streaming at `xhigh` or `max` effort.